**Don't we have to hook up Jira or something before Claude Tag can write docs from our Slack threads?**

No. Creating artifacts with Claude Tag, meaning generated documents, pages, charts, or files that Claude posts or links in the thread, works on Slack content alone. A decision doc or a customer reply drawn from a thread needs no connection at all.

An issue-tracking connection such as Linear, Jira, or Asana is optional. What it adds is the ability for Claude to file tickets from the draft. If your team only wants documents and replies, you can start without it; if you want a thread to end up as a ticket in your tracker, that connection is the one that matters.